Sorting a collection of saved HTTP requests into folders, the developer of an aquarium-care app wants a short note on each folder. Three folders belong to the agent that analyzes water-test logs, and he wonders whether one note about how data is handled can serve all three.

One note is enough. The folders map to the endpoints of Claude Managed Agents (beta), and its data-handling terms apply to exactly these:

* `/v1/agents`
* `/v1/sessions`
* `/v1/environments`

The note has two lines. First, these endpoints are not HIPAA eligible, a status that covers all Managed Agents sub-features. Second, they are not eligible for zero data retention (ZDR), except for self-hosted Managed Agents under Legacy ZDR. He can add a third line to the `/v1/sessions` folder: sessions are stateful resources, and transcripts persist until he deletes them.